**How to set up `ant` for a staging workspace and a production workspace**

A team that runs on the Claude API in two workspaces needs two logins for the `ant` CLI. Each token issued by an interactive `ant auth login` belongs to a single organization and to no more than one workspace, and the API returns only that workspace's resources. A *profile* is a named set of stored settings and tokens, so the working rule is one profile for each workspace.

1. Create the staging profile. The profile does not have to exist beforehand, because the login creates it. The browser then offers a picker for the organization and workspace.

```sh
ant auth login --profile staging
```

2. Create the production profile. If you already know the workspace ID, pass it with `--workspace-id`, which binds the profile directly and bypasses the picker.

```sh
ant auth login --profile prod --workspace-id wrkspc_01...
```

3. Choose the everyday default. A login that names a profile also makes that profile active, so `prod` is active at this point. Inspect the list, where `*` marks the active profile, and then switch back.

```sh
ant profile list
ant profile activate staging
```

4. Reach production for a single command. Either form below uses `prod` once and leaves `staging` as the default.

```sh
ant --profile prod models list
ANTHROPIC_PROFILE=prod ant models list
```

Before relying on these profiles, check that the shell does not export `ANTHROPIC_API_KEY` or `ANTHROPIC_AUTH_TOKEN`. Either variable outranks the profiles, and the only exception is a profile passed with `--profile` on `ant` 2.17.0 or later. Running `ant auth status` shows the credential source that won and the active workspace.